**Briefing: the five failure modes that lead an `/oss-review` memo**

*Subject:* Step 5 of the `/oss-review` skill, the open source license check in the ip-legal plugin of Anthropic's claude-for-legal repository.

The skill instructs Claude to call out five kinds of problem near the top of its memo, ahead of the package-by-package detail.

1. **License unknown.** A dependency whose license is unknown is classified as "needs review," not as permissive. The skill's reasoning is that an unclassified dependency should stop a ship decision, not slip through.
2. **License file conflicts with file headers.** Claude is to read both and report the conflict.
3. **Incompatible combinations.** The skill describes GPL-2.0 only combined with Apache-2.0 as historically a known incompatibility. It also asks for careful checking of MPL, EPL and GPL combinations.
4. **Non-OSI licenses posing as open source.** The named examples are SSPL, BUSL, Commons Clause, Elastic License and Confluent Community. These source-available licenses restrict commercial use, competing-service use, or both, and the skill does not treat them as open source. Its instruction is to read the license and not rely on GitHub's "open source" badge.
5. **License changes.** When a prior version of a package was permissive and the current version is source-available, the pinned version matters.

The fourth and fifth items often meet in one package: the question of whether a dependency is under a source-available license can turn on which version the project pins. As with every output of the ip-legal plugin, the memo is a draft for attorney review and not a legal conclusion.